Nightly jobs at a small agency run `claude -p` with `CLAUDE_CODE_SYNC_PLUGIN_INSTALL=1`, which makes Claude Code wait for plugins to install before the first query. One plugin marketplace is sometimes very slow to add, and on those nights the job sits idle far too long.

`CLAUDE_CODE_SYNC_PLUGIN_INSTALL_TIMEOUT_MS` puts a limit, in milliseconds, on the stage of synchronous plugin installation that includes adding marketplaces. While it is unset, Claude Code waits until that stage completes. The agency's developer allows one minute:

```bash
export CLAUDE_CODE_SYNC_PLUGIN_INSTALL=1
export CLAUDE_CODE_SYNC_PLUGIN_INSTALL_TIMEOUT_MS=60000
claude -p "Check the staging site for broken links"
```

If the limit is exceeded, Claude Code moves on to loading plugins from the marketplaces added so far, so a marketplace that wasn't added in time is left out of that step.